**I'm new to the ai-governance-legal plugin. Does the impact assessment check our use case against our own internal AI policy, and what happens if they conflict?**

It does. The aia-generation skill in Anthropic's claude-for-legal repository says every AI impact assessment should include an "AI policy diff," a cross-check against the AI policy commitments recorded in the plugin's configuration file:

```
~/.claude/plugins/config/claude-for-legal/ai-governance-legal/CLAUDE.md
```

Claude is told to flag every mismatch it finds between the use case and those commitments. A flagged conflict can't simply stay open, because the skill says, "One of them has to change before deployment." In practice either the policy gets updated or the system's design is altered.